`CLAUDE_CODE_AUTO_MODE_SERVER` does not guarantee that Claude Code's own auto mode classifier requests keep running behind an LLM gateway. Those requests are the fallback Claude Code makes when the server's checks on actions aren't reaching a session. Behind a gateway, approval prompts or denials can replace them even before February 16, 2027, whatever value the variable holds, including `0`. This happens when the API has stopped accepting the fallback requests.